`IZoomVideoSDKAudioHelper` (audio controls) and `IZoomVideoSDKVideoHelper` (video and camera controls) are among the helper classes of the Zoom Video SDK for Windows. The partner-built Zoom plugin's reference in anthropics/knowledge-work-plugins also lists `IZoomVideoSDKShareHelper` for screen sharing, `IZoomVideoSDKChatHelper` for chat messaging and `IZoomVideoSDKRecordingHelper` for cloud recording. `IZoomVideoSDKPhoneHelper` covers phone dial-out, `IZoomVideoSDKCmdChannel` is the command channel, `IZoomVideoSDKWhiteboardHelper` covers the whiteboard, and `IZoomVideoSDKAnnotationHelper` covers annotations.